**Is an API key required for a Console login to Claude Code?**

No. Signing in to Claude Code works whether or not an API key gets created along the way, provided the person has credentials for the Claude Console. Those Console credentials are what the user logs in with, and the choice between a sign-in with a key and one without a key remains open to Claude Console users.